Part of the work may be done already when you begin offering customers zero data retention (ZDR) through Amazon Bedrock. If the terms displayed in Anthropic's Verification Portal are a version you accepted before, no second acceptance is required. AWS may also have enabled ZDR on certain accounts, so ask your Anthropic account team for the list. What remains is handled account by account for those serving your customers, since Bedrock ZDR for Claude covers a whole AWS account.